A quality analyst at a travel agency needs to check, again and again, whether the company's booking agent still answers well after each change. She asks what the Speko plugin gives Claude for testing.

Speko groups these tools under `agents.evals`, where an eval is a test of an agent. The listing shows:

```
agents.evals.create
agents.evals.update
agents.evals.delete
agents.evals.list
agents.evals.generate
agents.evals.run
agents.evals.runs.list
agents.evals.runs.suggest_fix
agents.evals.suggest_prompt_fix
agents.evals.trends.get
agents.evals.character.set
```

The names cover managing evals, generating them, running them and listing past runs. Two tools suggest fixes, `agents.evals.runs.suggest_fix` and `agents.evals.suggest_prompt_fix`, and `agents.evals.trends.get` retrieves trends. With Speko connected to Claude, she can ask for these tasks in conversation.